`mcp_server_managed_auth_token_exchanged` is an activity in the Claude Compliance API feed (GET `/v1/compliance/activities`) that reports the outcome when a user attempts to obtain an access token for an MCP server through enterprise managed authorization, also called auto-connect. It does not cover every attempt. Repeated failures with the same cause may be reported once until the cause changes. Requests refused before a token exchange is attempted are not reported, with two exceptions: the "connector_scope_not_granted" and "identity_assertion_refused" failures, which are values of the `error_type` field.